**Self-signed cert acceptable for an Inference hooks endpoint while we're still in staging?**

No. The certificate has to validate against the public CA trust store, which a self-signed one does not. Inference hooks (available only to Claude Enterprise organizations) set these network requirements for the AI security server that Anthropic calls:

- The URL uses `https://` on port 443.
- The host is publicly routable.
- The certificate validates against the public CA trust store.

Staging machines often miss the second requirement as well. Private, loopback, and carrier-grade NAT address ranges are refused at connect time, so a server that sits in one of those ranges can't receive requests even when its certificate is valid.